Employees at a hybrid consultancy keep asking for a simple way to book a desk, change the booking, cancel it and check in on arrival. The internal tools developer maps these to Zoom Workspaces reservation endpoints using the granular-scopes reference in the Zoom plugin, in Anthropic's knowledge-work-plugins repository. Creating a reservation uses the OAuth scope `workspace:write:reservation`, updating uses `workspace:update:reservation`, and deleting uses `workspace:delete:reservation`. Fetching one by reservationId uses `workspace:read:reservation`, while getting a workspace's reservations uses `workspace:read:list_reservations`. Checking in or out uses `workspace:write:events`. Each of these six also has an `:admin` variant. One endpoint is narrower: "Get a user's workspace's reservations" is listed only with `workspace:read:list_reservations:admin`, with no plain form.